**Ever since IT rolled out a `managed-mcp.json`, my claude.ai connectors have vanished from Claude Code. Which of my settings brings them back?**

None of yours can. By default, a deployed `managed-mcp.json` takes exclusive control of MCP servers and suppresses the claude.ai connectors that Claude Code fetches itself, and users can't re-enable them. The fix belongs to your administrators, who can add this to managed settings:

```json
{
  "allowAllClaudeAiMcps": true
}
```

`allowAllClaudeAiMcps` is a Boolean with managed scope only, and it defaults to `false`. Set to `true`, it makes Claude Code load those connectors alongside the deployed `managed-mcp.json`. The `allowedMcpServers` and `deniedMcpServers` lists still apply to them, and cloud sessions on a host carrying `managed-mcp.json` keep connectors suppressed.